**Q: We went from Docker to Modal to Kubernetes with our Claude Agent SDK agent, following the Claude Cookbook hosting notebook. I assume there's a fourth tier we migrate to when traffic grows?**

There isn't one. The notebook's ladder for the Python research agent has three tiers: Docker (tier 1), Modal (tier 2) and Kubernetes (tier 3), and Kubernetes is the top. From there the work is tuning the deployment you have rather than migrating to another host. The three areas to tune are autoscaling, multi-region routing and durable session stores. For the last one, a `SessionStore` adapter mirrors session transcripts to shared storage such as S3, Postgres or Redis.